# Design note: what Claude Code removes from `installed_plugins.json`, and what it leaves

Claude Code records plugin installs in `installed_plugins.json`. Its handling of bad content depends on the kind of problem.

**Records under an invalid key are moved aside.** A record whose key isn't a valid plugin id is unusable by every version. Claude Code copies it into `installed_plugins.set-aside.<date>.<hash>.json`, drops it from the list, and loads the remaining entries normally. `claude plugin list` reports this with `install records under names that no version of Claude Code can use were removed from installed_plugins.json`, and repeats the note while a copy sits beside the main file. It closes with `Nothing needs doing about these copies.`

**An unreadable file is kept for a person to read.** After `installed_plugins.json could not be read and was rebuilt`, the old content is in `installed_plugins.unreadable.<date>.<hash>.kept`. Here the user has work to do: open that file, see what it recorded, and reinstall whichever plugins are missing.

**Neither side file is ever restored.** Claude Code doesn't read `.kept` files or `.set-aside` copies back. Both age out on the schedule of the `cleanupPeriodDays` setting.

**A record that another version probably wrote stays in place.** For `installed_plugins.json holds a record under "<id>" that this version of Claude Code cannot read`, removal is up to the user, and manual deletion comes last. The first option is:

```shell
claude update
```

Someone who can't update should uninstall the named plugin using the Claude Code version that wrote the record. Only when neither helps does the user delete the record from `installed_plugins.json` by hand, followed by a restart of Claude Code or `/reload-plugins`.